**Extending cache lifetime without breaking the order**

Imagine an agent on the Claude API whose requests start 20 minutes apart, so its developer wants cache entries that last an hour. The agent has an explicit `cache_control` marker on its static system prompt and automatic caching (top-level `cache_control`) for the conversation. Lengthening only the automatic entry is a mistake: the system marker stays at its 5-minute default, and longer lifetimes must precede shorter ones. An hour on the marker with 5 minutes on the tail would be valid, but for an hour throughout, both need `ttl: "1h"`.

```json
"cache_control": {"type": "ephemeral", "ttl": "1h"}
```